Checking only the running installs of a wrong tunnel leaves the job incomplete after a Claude Enterprise MCP tunnel domain or ID fix. Suppose that tunnel has one active install and one that is stopped. You collect three values: one from each of those and one from the corrected install, addressing every install by its own name. The values are certificate authority (CA) fingerprints, and gathering them is the **Compare the CA fingerprints** step.